A research group's workspace in a Claude Console organization has turned into a sandbox. The administrator, Mei, wants to label it that way and drop the old cost center label, and she worries that sending new labels will wipe the ones she leaves out.

They won't be wiped. The Admin API call `client.beta.organization.workspaces.update()` changes a workspace's name, display color, or tags, which are your own key-value metadata. New tags merge with the existing ones, and setting a tag to `None` removes it. In the Python SDK (`anthropic>=1.1.0`, admin credential required):

```python
workspace = client.beta.organization.workspaces.update(
    workspace.id, tags={"env": "sandbox", "cost-center": None}
)
print(workspace.tags)
```

Starting from `{"team": "research", "cost-center": "4711"}`, this prints `{'env': 'sandbox', 'team': 'research'}`. The call added `env`, removed `cost-center`, and left `team` alone.